**Is there a Claude plugin for closing the books at the end of the month?**

Yes. Month End Closer is a plugin listed in the Claude marketplace on claude.com, and its listing describes its scope as "Accruals, roll-forwards, variance commentary." Those three pieces of month-end close work map to what the plugin produces: a period-end accrual schedule with draft journal entries, roll-forward schedules that carry a balance-sheet account from its beginning balance to its ending balance, and commentary explaining why P&L and balance-sheet lines moved. The listing has an "Add to Claude" button for adding it. The plugin prepares material for a controller to review, and its close package is staged for controller sign-off.